"It matches, go ahead and try it," the admin at a pet food subscription company writes in chat. The developer has a prompt ready that makes Claude look up a delivery, but one more condition stands in the way.

When a Claude Enterprise MCP tunnel switches to a certificate authority (CA) that setup added, an Owner's confirmation that the install's CA fingerprint matches doesn't yet start the tool call test. The rest of the install has to catch up:

- **Helm:** wait until no old pod is left.
- **Docker Compose:** wait until each added host (a host that uses the first host's CA) has the new server certificate.

After that, test the tunnel with a tool call. A passing test is what allows the old CA to be revoked. If the tunnel is a research preview one, it needs release 3.0.0 or later for this procedure.